Where does the advisor tool live in the Claude API C# SDK? It is on the beta side, so the request is sent with `client.Beta.Messages.*` and not the non-beta `client.Messages.*` path. Beta tool definitions follow the `BetaTool*` family into `Anthropic.Models.Beta.Messages`, the namespace that the beta client path uses. The class to reference for the advisor tool is `BetaAdvisorTool20260301`.

```csharp
using Anthropic.Models.Beta.Messages; // types for client.Beta.Messages.*, used with BetaAdvisorTool20260301
```